**How unified Claude usage is reported on Team plans**

The new unified Claude experience combines chat and Cowork in one conversation on web, desktop, and mobile. Every chat starts the same way, and when a task needs to run code or work with files, Claude continues that chat in an Anthropic-managed cloud environment. On Team plans, the feature appears in Organization settings as Chat and Cowork unified, and usage reports have a line with the same name.

That line works like a new folder for the same work. Once a member has access to the unified experience, their chat and Cowork usage is filed under Chat and Cowork unified and not under Chat or Cowork. The move affects only the filing: how the usage is counted and how it is billed stay the same.

Three kinds of activity belong to the line: a member's chats, their cloud sessions, and their use of the Cowork desktop app. Other products are outside it and keep their own lines. Claude Code usage is still reported as Claude Code, and Claude in Chrome usage is still reported as Claude in Chrome, even for a member who has the unified experience.

The unit that decides the label is the individual member. Usage goes to Chat and Cowork unified if that member has access to the unified experience when the usage happens. A Team organization's reports can therefore show Chat, Cowork, and Chat and Cowork unified for the same day, and seeing all three together is not a reporting error.